`claude auto-mode critique` gives AI feedback on the custom entries you've written for Claude Code's auto mode classifier, the component that reviews tool calls in place of routine permission prompts. It covers your `allow`, `soft_deny`, `hard_deny` and `environment` entries, and it flags those that are ambiguous, redundant or likely to cause false positives.

```bash
claude auto-mode critique
```